**How to give a Claude Managed Agents agent a memory that lasts and gets tidied**

Suppose an agent triages bug reports, and each new session should benefit from what earlier sessions learned about the codebase.

**1. Keep the notes in a memory store.** A memory store in Claude Managed Agents is a collection of text documents that the agent both reads and writes. Its purpose is persistence across sessions, so a note about a flaky test written on Monday can be read in Thursday's session.

**2. Account for where the sandbox runs.** A self-hosted sandbox runs the agent's tool calls on your infrastructure while Claude stays on Anthropic's side. Memory stores work there too: your worker downloads the store into the sandbox and syncs it back to the store. Prebuilt self-hosted workers, which claim sessions from a self-hosted environment and run their tool calls, come in the `ant` CLI and in the Python, TypeScript and Go SDKs.

**3. Reorganize with a dream.** After many sessions the triage notes may need restructuring. The Dreams feature provides a job for this. A dream takes two inputs, a memory store and the transcripts of past sessions, and its output is a new memory store with the material reorganized.

**4. Let the agent start itself.** If triage should happen regularly, use a scheduled deployment. It runs the agent on a cron schedule, so sessions begin without a person or an application starting each one.

The two memory features have separate roles. The memory store is what the agent reads and writes as it works, and the dream is a job that produces a better-organized store from the existing one and the session history.